**Q: How do I list a memory store and get the file text back too?**

Pass `view="full"`. In the Python SDK for Claude Managed Agents, that argument is what includes file content in the list response:

```python
from anthropic import Anthropic

client = Anthropic()

page = client.beta.memory_stores.memories.list(
    store.id,
    view="full",
)
```

In this call, `store` is the object returned by `client.beta.memory_stores.create(...)`, and its ID starts with `memstore_`. A memory store is a named container for text files that an agent reads and writes during sessions. The feature is in public beta and the API may change before general availability. The SDK adds the required `anthropic-beta` header automatically for methods under `client.beta`, and memory store methods require a recent SDK release.